`modernize-brief <name> [target-stack]`, part of the Code Modernization plugin for Claude Code, produces the phased plan that a steering committee approves. Nothing is built until that approval is given. A separate command, `modernize-harden <name>`, runs a security scan of the legacy system and produces a reviewed patch. The user applies that patch themselves.